Priya maintains scheduling software for a chain of dental clinics and is starting her first MCP server in TypeScript. She has an empty project folder and wants compiler settings she can start from. The mcp-builder skill in the anthropics/skills repository answers this in its Node/TypeScript guide for SDK v2 (`skills/mcp-builder/reference/node_mcp_server_v2.md`), which recommends this `tsconfig.json`:

```json
{
  "compilerOptions": {
    "target": "ES2022",
    "module": "Node16",
    "moduleResolution": "Node16",
    "lib": ["ES2022"],
    "outDir": "./dist",
    "rootDir": "./src",
    "strict": true,
    "esModuleInterop": true,
    "skipLibCheck": true,
    "forceConsistentCasingInFileNames": true,
    "declaration": true,
    "sourceMap": true
  },
  "include": ["src/**/*"]
}
```

The compiler reads everything under `src` and writes its output to `dist`, matching the guide's project layout, where the entry point is `dist/index.js`. Both `target` and `lib` are ES2022, and both module settings are `Node16`. Six flags are switched on: `strict`, `esModuleInterop`, `skipLibCheck`, `forceConsistentCasingInFileNames`, `declaration` and `sourceMap`.